Hana is a graduate student who had thoughts of suicide last winter. She feels calmer now and wants something ready in case those days return, but she wonders whether to wait until she needs it.

Now is the better time. Claude's crisis support resources include a safety plan, a short personal guide for hard moments that she can create on the nonprofit Koko's website. It is best made while a person feels a little steadier, so that it is there to come back to when things get harder. Anyone can benefit from one, including as preparation in case such thoughts ever arise, and it is especially helpful for people like Hana who have had thoughts of suicide or self-harm. It doesn't substitute for crisis support; in a crisis she should contact a helpline at claude.findahelpline.com, or emergency services if in immediate danger.